**Suppose someone pastes a link into a message to our agent on Bedrock. How can I tell from Terraform whether the agent's fetch tool may open it?**

Read the agent with the Anthropic Terraform provider's `anthropic_beta_bedrock_agent` data source, which represents a Managed Agents agent on Amazon Bedrock, and check `tools.agent_toolset_20260401.configs.web_fetch.url_sources.user_input`. That read-only attribute states whether URLs in the text of user messages may be fetched by the web_fetch tool. A null value means that it was not set, and URLs in user messages are then allowed. It is one of three attributes under `url_sources`; the other two, `client_tool_results` and `server_tool_results`, concern URLs that come from tool results.